`ghe_user_connected` and `ghe_user_disconnected` are Compliance API activity types listed by `GET /v1/compliance/activities`. The first, the `GheUserConnected` object, means a user connected to a GitHub Enterprise (GHE) instance. The second, the `GheUserDisconnected` object, means a user disconnected from one. On both types, `ghe_configuration_id`, the ID of the GHE configuration, is optional and may be null, so code that reads it must handle a missing value.